Once prompt tuning is finished for a Claude-powered app, a slightly cheaper setup may have become good enough, and a cost-reduction search checks for that with one more test. The candidate either drops effort by a single notch or drops the model by a single tier while keeping the effort level that just passed the eval. On a grid of model tiers against effort levels, that move is described as down-left, and the test is the Step 4 re-probe.